A market-research agent ran out of its spending allowance in the middle of a misguided scraping task. The agent has been paused and unpaused since, and the session sits quietly. The team lead worries that a colleague will top up the allowance later.

The worry is justified. On a self-hosted Claude Managed Agents server, a session stopped at its budget shows `budget_reached` as the `stop_reason.type` of its newest `session.status_idle` event. Its turn can continue when someone raises or removes the budget.

If that turn must never continue, archiving the session prevents it, and no new pause of the agent is needed. Archiving can't be reversed, and the session can lose `/workspace`. The lead should copy the session's files first and archive the session second.